Before writing any application code, Carlos, a site reliability engineer, likes to try a call from the terminal. Today he wants to see one Slack channel's Claude configuration with a single command.

The Claude API's Get Slack Channel endpoint for Claude Tag, which is in beta, can be called with curl. He sets `ID` to the channel's identifier, which starts with `slch_`, and `ANTHROPIC_API_KEY` to his key:

```bash
curl https://api.anthropic.com/v1/organizations/claude_tag/slack_channels/$ID \
    -H 'anthropic-version: 2026-10-21' \
    -H 'anthropic-beta: experimental-claude-tag-2026-10-21' \
    -H "Authorization: Bearer $ANTHROPIC_API_KEY"
```

The API key travels as a Bearer token in the `Authorization` header. Because the command has no `include_inherited` parameter, the `settings` in the response are the ones that the channel itself stores, and any null among them marks an inherited setting.